# Worked example: what renders and what stays cached across two Claude requests

An agent on Claude Opus 5.6 uses the Messages API with the beta header `mid-conversation-system-clear-at-2026-08-21`. Its first request ends with these two messages:

```json
[
  {
    "role": "user",
    "content": [
      {
        "type": "tool_result",
        "tool_use_id": "toolu_01",
        "content": "...",
        "cache_control": { "type": "ephemeral" }
      }
    ]
  },
  {
    "role": "system",
    "clear_at": "next_user_message",
    "content": "Request independent reads in one turn."
  }
]
```

The second entry is a turn-scoped system message: it *renders* (the model receives its text) only while no user message follows it.

**Request 1.** The reminder renders. The prompt caching breakpoint is on the `tool_result`, the last block of the preceding user turn, because `cache_control` is disallowed on a turn-scoped message's blocks. A cleared message is never in a cache key, so a breakpoint there would have nothing to match. The top-level automatic caching field likewise passes over turn-scoped messages when choosing a breakpoint.

**Request 2.** Claude replied with a `tool_use` block. The application appends that assistant turn and a user message with the tool's result, which clears the reminder. The reminder stays in the array, yet it contributes zero input tokens to the response's usage or to a token count. The breakpoint on the `toolu_01` result still matches, as would any earlier one. Of the existing history, only the single assistant turn between the reminder and the new user message is reprocessed. For the model to see the reminder again, the application appends a new copy after the latest `tool_result` message.

**A different continuation.** Had the assistant turn paused with `pause_turn`, or had the tools run in a server-side loop, no user message would have been added. The original reminder would still render on that continuation.